**Q: So I ran a Managed Agents deployment from my Rust service, and now I want to look that run up again. I expected the runs to hang off `deployments()`, the way threads hang off `sessions()`. Where are they?**

Runs have an accessor of their own. In the Anthropic Rust SDK, you read them through the beta accessor `client.beta().deployment_runs()`, which is not nested under `deployments()`. It has two methods:

- `retrieve(DeploymentRunRetrieveParams)` calls `GET /v1/deployment_runs/{deployment_run_id}` and returns `BetaManagedAgentsDeploymentRun`.
- `list(DeploymentRunListParams)` calls `GET /v1/deployment_runs` and returns `Page<BetaManagedAgentsDeploymentRun>`.

```rust
// params is a DeploymentRunRetrieveParams
client.beta().deployment_runs().retrieve(params).await
```